**Briefing: Notices Attached to the Mercury Plugin Listing**

*Subject.* The Claude marketplace carries a plugin called Mercury. Its summary reads: "Understand your finances, organize/categorize transactions, and set up payments and transfers for approval in Mercury." Adding it means connecting a Mercury account to Claude. Three notices appear on the page, each addressing a different question.

*What kind of company is Mercury?* According to the listing, Mercury is a fintech company, not an FDIC-insured bank. The listing names the providers of banking services as Choice Financial Group and Column N.A., Members FDIC.

*How far can the output be relied on?* The same footnote says that AI-generated responses and suggested actions may vary and are not guaranteed. It closes with a request: "Please review outputs before taking action." The warning covers both the answers a user reads and the actions suggested to them.

*Who controls the tools?* The marketplace page advises using plugins only from developers the user trusts. The reason given is that Anthropic does not control which tools developers make available. Anthropic also cannot verify that those tools will work as intended or that they won't change.

*How the notices divide up.* The first concerns the institutions behind the account, the second concerns what the AI produces, and the third concerns the developer's tools and the limits of what Anthropic can verify about them.